When a defect investigation points at a vendor, the finding has to travel from the skill that investigates causes to the skill that handles sourcing. In Anthropic's claude-for-manufacturing plugin (anthropics/claude-plugins-official on GitHub), that path is Chain 5, "supplier-caused escape to alternate source". The sender is `root-cause-capa` and the receiver is `supplier-quote-request`, and the payload passed between them is governed by version 2 of a contract called the supplier-caused flag.